**Script-defined agents in a dynamic workflow**

A script-defined agent is an agent that a dynamic workflow script defines on a self-hosted Claude Managed Agents server. Dynamic workflows (beta) let an agent write such a script to start many agents and combine their results. The agents that the script starts run as threads of the same session. A script-defined agent has the tools, the credentials and the permission policies of the session's agent.